Check the model first when planning a Claude batch whose responses need an unusually high output limit. The Message Batches API, which handles Messages API requests asynchronously, allows up to 300,000 for `max_tokens`, but that figure belongs to a beta feature and holds on supported models only. A job built on Claude Sonnet 5.6 or Claude Opus 5.6 cannot get it. For a supported model, the beta to enable on the batch is called `output-300k-2026-03-24`.